# Questions and Answers: Repeated Calls, External Entities and Failures in MCP Tools

These answers come from the MCP server best practices reference in the mcp-builder skill, part of the `anthropics/skills` repository. Annotations are boolean values that help clients understand a tool's behavior.

**Which annotation says that repeating a call changes nothing further?**
`idempotentHint` indicates that repeated calls with the same arguments have no additional effect. It defaults to false.

**Which annotation says that a tool reaches beyond itself?**
`openWorldHint` indicates that the tool interacts with external entities. It defaults to true.

**Can a client treat either value as a security guarantee?**
It cannot. The reference calls annotations hints and says clients should not base security-critical decisions solely on them.

**Where does a tool report a failed operation?**
The error belongs inside the result object, not at the protocol level. The reference also says to use standard JSON-RPC error codes.

**What does such a result look like in TypeScript?**
The reference wraps the operation in `try`/`catch`:

```typescript
try {
  const result = performOperation();
  return { content: [{ type: "text", text: result }] };
} catch (error) {
  return {
    isError: true,
    content: [{
      type: "text",
      text: `Error: ${error.message}. Try using filter='active_only' to reduce results.`
    }]
  };
}
```

Both branches return a `content` array with a text item. Only the failure branch sets `isError: true`, and its text follows `error.message` with a suggested next step, in this case a filter that reduces the results.